`onboarding` is the setup skill in Anthropic's Claude for Manufacturing plugin. It asks which ERP, CAD, maintenance and document systems the plant uses, and it tests the four systems the plugin works with. It takes whatever documents the user has to hand so that it asks only what those documents don't answer, and it learns the plant's exports, shift pattern and vocabulary. When finished, it hands back a list of anything still missing, the skills that those gaps limit, and the options for connecting every other system the user named.